**Someone mentioned a "token provider" for long GitHub Actions jobs that call Claude. Our pipeline is in Java, so does that work for us?**

Java is the exception. With Workload Identity Federation (WIF), a token provider is something you pass to the Anthropic SDK in place of the token file path, and it calls GitHub's `ACTIONS_ID_TOKEN_REQUEST_URL` directly. That endpoint remains valid for the whole job, so it can supply a fresh identity token. This option is available except in Java. For your pipeline, stay with `ANTHROPIC_IDENTITY_TOKEN_FILE`, which the SDK rereads on every refresh. GitHub's tokens last roughly 5 minutes, so when the job outlives the Anthropic access token, rerun the fetch step periodically or in a background loop.